**Q: We'd like to bring our own files into Bigdata.com in Claude. What are the document tools called, and what other helper tools are listed?**

Bigdata.com's Claude marketplace listing has three document tools: bigdata_upload_document, bigdata_list_documents and bigdata_fetch_document. Watch the endings, since the list tool uses the plural "documents" while upload and fetch use the singular. Four further tools appear alongside them in the listing: bigdata_list_tags, bigdata_list_connectors, bigdata_help and bigdata_mcp_instructions. For a team working with its own files, the relevant feature in the listing is that Bigdata.com can search private documents alongside the public corpus and cite them the same way.